**Q: I've written my virtual microphone class for the Zoom Video SDK on Windows. How do I actually plug it in so the SDK uses it?**

The "Send Raw Audio" example in the Zoom plugin (anthropics/knowledge-work-plugins) does it in four steps. It fetches the audio helper and returns if that pointer is null. It creates a `VirtualMic`, the example's class implementing `IZoomVideoSDKVirtualAudioMic`. It hands that object to `setExternalAudioSource()`. Finally, it calls `startAudio()`.

```cpp
void StartVirtualMic() {
    IZoomVideoSDKAudioHelper* audioHelper = sdk->getAudioHelper();
    if (!audioHelper) return;

    VirtualMic* virtualMic = new VirtualMic();

    ZoomVideoSDKErrors err = audioHelper->setExternalAudioSource(virtualMic);
    if (err != ZoomVideoSDKErrors_Success) {
        std::cout << "setExternalAudioSource failed: " << err << std::endl;
        return;
    }

    audioHelper->startAudio();
}
```

That last call triggers the mic's `onMicStartSend` callback, where the example begins sending audio.